**An overnight batch with gaps in its output**

An overnight summarization batch on the Claude API reports zero errors, yet several rows of the output table are blank the next morning. Filtering for failures finds nothing, because declined batch requests aren't filed as failures. They carry the same result type as requests that got an answer, `succeeded`. To locate them, go through each succeeded result and look for a `stop_reason` of `refusal`. The requests found that way are the ones to collect and resubmit.